Scaling Qdrant vector search, optimizing its performance, working on search quality and monitoring it are four subjects addressed by one plugin in the Claude plugin marketplace. The same plugin also covers deployment, model migration, version upgrades and SDK usage. Qdrant packages agent skills for all of these topics under the name Qdrant Skills.